The owner of a chain of garden centers sets a region, a product category and a date span on her dashboard. She expects the headline numbers, the charts and the table to agree on the same slice of data.

That agreement comes from `applyFilters()`, the combined filter method in the build-dashboard skill of Anthropic's data plugin (anthropics/knowledge-work-plugins). In the skill's template it reads four filters: region, category, start date and end date. It rebuilds `this.filteredData` from `this.rawData`, the full set of rows, excluding any row that fails an active filter. It then refreshes the KPI cards (the headline figures), the charts and the table.

```javascript
this.filteredData = this.rawData.filter(row => {
    if (region && row.region !== region) return false;
    if (category && row.category !== category) return false;
    if (startDate && row.date < startDate) return false;
    if (endDate && row.date > endDate) return false;
    return true;
});

this.renderKPIs();
this.updateCharts();
this.renderTable();
```